**Opening and closing compared: the Android WebView lifecycle in the Zoom plugin**

Anthropic's knowledge-work-plugins repository contains a partner-built Zoom plugin for Claude, and the plugin's virtual-agent skill numbers the steps that an Android app takes when it runs Zoom Virtual Agent in a WebView (Android's component for showing web content in an app). The first two steps and the last three can be set side by side, because they deal with different concerns.

| Step | Position | What the app does | What the skill names |
|---|---|---|---|
| 1 | Opening | Builds an intent | URL and policy flags |
| 2 | Opening | Configures the WebView | `JavaScriptEnabled`, optional multi-window support |
| 5 | Later | Handles callbacks | `@JavascriptInterface` |
| 6 | Later | Routes | URL actions and handoff payloads |
| 7 | Closing | Closes the view and cleans references | On exit |

The opening pair is about preparation. An intent holding the URL and policy flags is built first, and the WebView is configured second. Of the two settings listed for that configuration, only multi-window support is marked optional.

The later steps deal with callbacks, routing and exit. According to the skill, callbacks are handled through `@JavascriptInterface`, and the step after that routes URL actions along with handoff payloads. The lifecycle ends on exit, when the view is closed and references are cleaned.

Two similar-looking identifiers belong to different steps. `JavaScriptEnabled` appears in WebView configuration at step two, whereas `@JavascriptInterface` appears in callback handling at step five. Their capitalization differs too: the first has a capital S in "Script" and the second does not.